A treasury analyst types a quick request into Claude Code: a link showing USDC movements for Q1. Her organization holds several USDC variants, and she did not say which year.

The tres-ledger-link skill in the TRES Finance plugin for Claude Code tells Claude to ask before generating in exactly this kind of case. It names both examples as ambiguous: "USDC" when the organization has multiple USDC variants, and "Q1" without a year. The reason it gives is that a wrong value silently produces a broken or empty view, with nothing to signal the mistake. So Claude asks the analyst which variant and which year she means.

The skill adds a second rule: include only the filters the user explicitly asked for. The TRES Finance dashboard fills in defaults for everything else, and extra parameters only add noise to the URL.